Replay Theater, a Claude Code mod for stepping through file edits, requires Claude Code 2.1.287 or later, where mods (plugins with a hooks module) load by default. It was built and tested on 2.1.280, and this check passes on 2.1.285:

```bash
claude plugin validate ./replay-theater
```

A terminal is also required. The pane is placed inline above the prompt, or docked to the right in the fullscreen layout. No environment variables or configuration are needed.